**Q: I told `/claude-api latency-optimize` to "find what you can" and now my files have been modified, with no confirmation prompt. Did it overstep? Should I check my git log too?**

It acted within its rules. A request for changes, such as "find what you can", "make it faster" or an idea to try, is itself permission to edit the working tree of your Claude API project without asking again.

That permission stops at editing. Committing needs its own yes and so does spending money, so your log should show no commits you didn't approve. The edits are left uncommitted and made one at a time or each as its own patch, so you can revert any one alone. Each edit is still a proposal until it has been measured.